To have a blocked production agent hear "no" immediately, and to have the circuit breaker function, one more service must be left running. Skipping it does not open anything up: the OpenShell gateway is configured never to approve a proposed rule on its own, so the proposal simply sits without an answer. That optional service, during the Run phase of the openshell-policy quickstart in anthropics/claude-quickstarts, is the reviewer.